A self-employed photographer asks Claude to help with a W-9, and the form's fields come back as `f1_1`, `f1_2`, `f1_3` and `c1_1`, names that say nothing about their purpose. The `/pdf-viewer:fill-form` command, in the PDF Viewer plugin of Anthropic's knowledge-work-plugins repository, tells Claude what to do when field names are cryptic. Claude uses the `interact` tool with `get_screenshot` on each page that has fields, then reads the visual labels next to each field's bounding box to understand what the field is.

In the command's own W-9 example, the screenshot of page 1 shows that `f1_1` is next to "Name", `f1_2` is "Business name", and `c1_1` is the "Individual" checkbox. With that mapping worked out, Claude fills each field by its name.